**Giving Claude Sentry context for debugging**

Debugging applications faster by letting Claude work with Sentry context is the stated purpose of one listing in the Claude marketplace on claude.com. That listing sums up the job as a way to "search, query, and debug errors intelligently" and offers an "Add to Claude" option for people who want to use it. The product behind this description is the Sentry connector, listed under the name Sentry.